An indie game developer needs a higher-resolution version of a trailer and dislikes picking the first tool offered. He would like to know whether a second upscaler is available and how the prices of the two line up.

QuickDesign has two related options. Alongside the Topaz model `topaz-video-upscale`, the QuickDesign skill names a sibling, `bytedance-video-upscale`. The skill describes it as similar, but with a different cost ladder and an additional `pro_multiplier` in its pricing. Because the two are priced differently, the skill points to a single command that compares them by their shared category:

```bash
quickdesign cost --category video_upscale
```

Running it lets the developer compare the cost of the ByteDance and Topaz upscalers before he decides which one to apply to the trailer.